An agency developer, Kwame, plans to copy a client's whole CRM record, about 30 fields including a long biography, onto the container that holds his agent's notes.

That container is a Claude API memory store, created through the beta endpoint `POST /v1/memory_stores`. Its optional `metadata` field takes key-value pairs for Kwame's own use, which the agent doesn't see, but the field has firm size limits. A store holds at most 16 pairs. Each key must be 1 to 64 characters long, and each value is a string of at most 512 characters.

Thirty fields exceed the 16-pair cap, and the biography won't fit if it runs past 512 characters. Kwame keeps a few short identifiers in `metadata`, such as the client's record number, and leaves the rest in the CRM.